**Reviewing only the changes since a given commit**

To have Claude Code examine what changed on a branch after a particular point in its history, give that point as the comparison base. A commit id identifies it, and so does a tag. The reviewer agents then look at the branch's changes since that commit. This is an option of ultrareview, the research preview cloud review, where the commit id or tag is typed after `/code-review ultra` just as a base branch name would be.